**Does our leaver checklist need an item for API credentials?**

*It covers laptop return and removal from Claude Enterprise. One of this month's leavers built our member sync and generated the Admin API key it uses.*

Add one. Admin API keys belong to the organization and keep working after their creator is removed, and a key's secret is usable by anyone who has a copy. For a leaver who created keys, the checklist item has three steps:

1. Create replacement keys.
2. Switch integrations, such as your member sync, to the new keys.
3. Delete the old keys, either in the **Keys** section at https://claude.ai/admin-settings/api-access or at https://admin.claude.com/api-keys.

Deleting last means the sync is never left without a working key.